`"adaptive"` is the value of the thinking `type` that selects adaptive thinking, the mode in which Claude determines whether and how much to think before it answers. On Claude Platform's OpenAI SDK compatibility layer, this value isn't accepted. A request sent through that layer with the thinking configuration below returns a 400 error, so adaptive thinking can't be requested this way on that endpoint.

```json
{"type": "adaptive"}
```